While writing a bug report for a colleague's Claude Code plugin, Amara wanted to state which build she was running. She ran `claude plugin list` in her shell and found `Version: unknown` on the plugin's entry.

Her plugin was installed from a git repository. Claude Code uses a commit as such a plugin's version, and `Version: unknown` can mean that it couldn't read that commit. This applies whether the plugin has its own repository or sits inside a git-hosted marketplace, which is a catalog that Claude Code installs plugins from.

Claude Code v2.1.302 or later clones in a format it can read the commit from. Amara runs `claude update`, then updates the marketplace with `claude plugin marketplace update` and the plugin with `claude plugin update`, giving each command the matching name. The `Version:` line should then show a value such as a 12-character commit ID.